**A bad web tool setting surfaces when it is submitted**

A mistake in an agent's web search or web fetch configuration is caught on the request that carries it. In Claude Managed Agents, which uses the `managed-agents-2026-04-01` beta header, that can be a call that creates an agent or a call that updates one. It can also be a call that creates or updates a session, provided the call includes `tools`. If a `web_search` or `web_fetch` setting is malformed or outside its limits on any of these four requests, the API answers with a 400 whose error type is `invalid_request_error`.